Tomasz has just joined a game studio as a sound designer. A Claude feature his teammates mention seems to be controlled by the company, and he doesn't know whom to ask about it.

On Claude Team and Enterprise plans, he can look in Settings > Account. If his studio has set an internal help contact, the person or team inside the organization whom members contact about access, seats, and features the organization manages, it appears there under the label "Your organization's help contact." The entry shows the email address, plus a name if the Primary Owner or Owner who set it added one. If the studio hasn't set a contact, Tomasz sees the Primary Owner's name and email instead. He should look outside the phone app, because the help contact doesn't appear in the Claude mobile apps.